**Compose verbs and edit verbs compared: the QuickDesign verb library**

The QuickDesign skill, part of the quickdesign plugin in anthropics/claude-plugins-community on GitHub, keeps a verb library for prompts sent to the image-edit model `nano-banana-2` (Gemini Flash Image). The library sorts prompt openings into two groups. Compose-style triggers ask for a new image and are to be avoided for UGC (user-generated content) unless the setting changes. Edit-style triggers ask for a change to an existing picture and are the default for avatar edits. In these prompts, `@Image1` is the user's avatar, such as a creator selfie.

| Compose-style triggers (avoid for UGC unless the setting changes) | Edit-style triggers (default) |
|---|---|
| "Compose a vertical 9:16 frame..." | "Edit @Image1 to add..." |
| "Generate a UGC creator selfie video frame..." | "Modify @Image1 by adding..." |
| "Create an image of..." | "Take @Image1 as-is and only change..." |
| "Render a scene where..." | "Preserve every pixel of @Image1 except for..." |
| "Produce a photo-realistic..." | "Keep @Image1 unchanged. Add..." |
| "Build a composition..." | "Same exact image as @Image1, but with..." |

The two columns are separate lists, not line-by-line replacements. Every edit-style entry names `@Image1`.

According to the skill, the compose-style group makes `nano-banana-2` draw a fresh image that is only inspired by the references. The face stays the same person's, yet the avatar's lighting, grain and lo-fi authenticity disappear, leaving a polished, synthetic look.

One trigger in the library is a description rather than a verb. The skill warns that the phrase "Photo-realistic Instagram/TikTok creator clip aesthetic" is enough by itself to cause regeneration, because `nano-banana-2` re-renders the image to fit its own idea of a TikTok aesthetic.